Two tickets reach a shipyard's platform developer on the same morning, both about one company-published welding-spec extension for Claude. The first asks to drop the company-wide rule on it. The second asks to drop only the apprentices' exception.

One endpoint in the Plugins API for Claude Enterprise serves both tickets: `DELETE /v1/organizations/plugins/{plugin_id}/installation_settings/{target}`. Installation settings control who can use an organization-owned plugin, and the `{target}` segment decides which setting goes.

For the first ticket, `{target}` is the literal `organization`, which removes the plugin's own organization-wide setting. For the second, `{target}` is the apprentices' group ID, which begins with `rbac_group_`. Removing the group's setting does not necessarily cut off or grant access: its members fall back to the organization-wide value, or to a setting held by another of their groups. Either request needs an Enterprise Admin API key with the `write:plugins` scope.